Asking questions of Zoom AI Companion, generating a meeting summary and producing smart recording highlights are the three AI Companion features for which the Zoom Meeting SDK has constants, according to the Zoom plugin's AI Companion Integration guide (anthropics/knowledge-work-plugins). The SDK controls AI Companion in embedded meetings. Questions correspond to the constant `QUERY`, summary generation corresponds to `SMART_SUMMARY`, and recording highlights correspond to `SMART_RECORDING`.